How the Claude Office add-ins (Excel, PowerPoint, Word, Outlook) are managed and connected decides where document restrictions are configured. Connections made with an API key, a gateway, Microsoft Foundry, Google Cloud Vertex AI, or Amazon Bedrock rely on `access_policies`. Add-ins managed from the Enterprise Admin Console take their document access policies from that console's Office Agents page. Each of these two routes stands in for the Enterprise plan feature found in Claude Organization settings, which is sensitivity label blocking for Microsoft Purview labels.